**Connectors Directory and domain-ownership proof**

Anthropic's Connectors Directory, the catalog of MCP servers used across the Claude products, doesn't ask for domain-ownership proof when a server is listed. Neither DNS proof nor `.well-known` proof is required. That requirement belongs only to the open MCP Registry, which is distinct from Anthropic's directory. A submitted server still has to meet the directory's security and compatibility standards.